Token counting is a Claude API feature that reports how many input tokens a request contains before an app sends it. With that number, the app can stop a request that won't fit the model or that would cost more than the app allows. It suits apps that can't predict request length. A PDF summarizer is a typical case: one person uploads a two-page memo, and the next uploads a 500-page manual. A request that is too long for the model fails, and longer requests cost more, so counting first addresses both problems.